Reading every page of Bundles from the Claude Tag API can still produce an incomplete inventory. Suppose Claude Tag has created a Bundle, a named set of access such as connectors and repositories, for a particular Slack channel: that Bundle is absent from the results. It belongs to the category of Bundles that Claude Tag manages, which List Bundles omits. Claude Enterprise organizations, the only users of this beta API, should treat the omission as a known audit gap.